**Lab exercise: tracing a chat backend with the Anthropic Java SDK**

**Goal.** Give a chat backend's Claude API client its own OpenTelemetry tracer provider, set its content mode to `CONTENT`, and label a call with the conversation it belongs to. The exercise assumes a built `tracerProvider` and message parameters in `params`.

**Step 1: imports.** The tracing types come from `com.anthropic.core.opentelemetry`, while `RequestOptions` comes from `com.anthropic.core`.

```java
import com.anthropic.core.RequestOptions;
import com.anthropic.core.opentelemetry.OpenTelemetryContentMode;
import com.anthropic.core.opentelemetry.OpenTelemetryOptions;
import com.anthropic.core.opentelemetry.OpenTelemetryRequestOptions;
```

**Step 2: the client.** Load the existing options with `OpenTelemetryOptions.fromEnv()` and edit them through `toBuilder()`. Beginning there retains the options that `fromEnv()` read. The nested `traces()` object is edited the same way.

```java
var envOptions = OpenTelemetryOptions.fromEnv();
var client = AnthropicOkHttpClient.builder()
    .fromEnv()
    .openTelemetry(envOptions.toBuilder()
        .tracerProvider(tracerProvider)
        .traces(envOptions.traces().toBuilder()
            .contentMode(OpenTelemetryContentMode.CONTENT)
            .build())
        .build())
    .build();
```

**Step 3: the call.** The conversation ID is a request option and is supplied on the single call that it labels.

```java
var message = client.messages().create(params, RequestOptions.builder()
    .openTelemetry(OpenTelemetryRequestOptions.builder().conversationId("conv_42").build())
    .build());
```

**Check.** Confirm that `toBuilder()` appears twice in step 2, once for the top-level options and once for `traces()`.